**Decision guide: continue, replay, or drop the message thread**

When your code sends the `thread` field itself on the Claude Messages API (message threads, beta `message-threads-2026-08-12`), each turn takes one of three forms.

**Continue** when the conversation is still using a thread and you hold the id of the latest response. Send only the new messages.

**Create** when there is no stored id, as on the first turn, or when a continue request failed with `thread_not_found`, `thread_already_continued` or `thread_continue_in_flight`. Creating after such a failure is called a replay: your saved history and the new messages travel together with `thread={"type": "create"}`.

**Drop the thread** in two situations. One is a `thread_unsupported_request` error, whether it came from a create request or a continue request. The other is `thread_not_found` on the continue request that directly follows a replay. Either way, the current turn and every later turn of that conversation go without a thread.

These codes are found at `error.details.error_code` in the error body. On a continue request, let any code other than these four propagate as an error.

An unthreaded turn in Python looks like this, with `SYSTEM` as the system prompt and `history` as your own copy of the conversation:

```python
reply = client.beta.messages.create(
    model="claude-opus-5-6", max_tokens=16000, cache_control={"type": "ephemeral"},
    system=SYSTEM,
    messages=history + new_messages,
)
```

Both the `thread` argument and the `message-threads-2026-08-12` beta are gone. The system prompt and the entire conversation are sent on each turn. Replays and unthreaded turns alike are assembled from `history`, so your code has to maintain it even while continue requests are succeeding.